**The Admin role in the Claude Console**

Admin is a Claude Console role that can perform all actions available to the User, Developer, and Billing roles. That includes, for example, managing API keys, which a Developer can do, and managing billing details, which the Billing role can do. Beyond those combined actions, an Admin can manage users and their role assignments.